**Network events in Claude Tag**

Network events are the entries found in the **Network events** export on the Claude Tag **Activity** page. They cover outbound requests Claude makes through Agent Proxy or through a self-hosted Agent Proxy, for Claude Tag sessions in Slack and for the sessions and routines those sessions start. Anthropic can keep them on a best-effort basis only. Some compliance settings result in an organization getting no network events at all.